The Zoom Meeting SDK, as described by the `build-zoom-meeting-sdk-app` skill in the partner-built Zoom plugin of anthropics/knowledge-work-plugins, embeds the full Zoom meeting experience into another application. The skill names four kinds of integration that it serves: web, mobile, desktop and headless. The skill's own summary reads, "Embed the full Zoom meeting experience into web, mobile, desktop, and headless integrations."